**Q: Skill or connector in Claude Science? Do I pick one per question?**

Usually you don't, since Anthropic's Claude Science guide says most real questions use both. The choice depends on where the answer lives.

Use a connector when the answer is in your organization's own systems, such as an ELN, a CTMS or a regulatory document repository, and entitlements matter. Use a scientific data skill when the answer is in the public record and the value lies in querying it precisely, reproducibly and in combination with other sources.

In the combined pattern, Claude pulls the internal context through a connector, grounds it against public reference data through a skill, and returns an analysis the scientist can verify line by line.